**Can I paste in Anthropic's full Linked billing refresh sample and call it done? We run several replicas.**

It needs work from you first. The sample, for customer token refreshes in the Claude Platform OAuth beta, leaves out three things:

* A lock shared by all replicas. The built-in lock doesn't reach your other replicas.
* Waiting and resending after a `429` or a `503` refusal (`retry-after` plus top-level `"type": "error"`). The sample reports these as errors.
* Pausing your other customers' refreshes, on every replica, after a lost refresh.

You also implement `load_tokens()` and `save_tokens()` against your own secret store. In Python they start as stubs:

```python
def load_tokens(connection_id: str) -> ConnectionTokens:
    """Reads the connection's newest tokens from your secret store."""
    raise NotImplementedError("Read the tokens from your secret store.")
```

`ConnectionTokens` is the sample's record of a connection's tokens, expiry times, and hold state.